**Q: My company sign-in for Claude Code ran out. I'm new here and mostly use VS Code. How do I get back in?**

When your sign-in to an organization managed from the Enterprise Admin Console has ended, there are two ways to renew it.

In VS Code, look in the Claude Code chat tab for **Sign in again**, click it, and pick your organization.

In a terminal, run this command and select your organization:

```bash
claude auth login
```

If **Sign in again** doesn't appear in VS Code, use the terminal route. Choose the organization and not your personal account, since your company's console settings don't apply to Claude Code under your own account.